**Readable summary, encrypted original**

Developers using the Claude Messages API never receive Claude's raw reasoning as text. What they can read is at most a summary, and otherwise nothing. The complete reasoning still travels with the response in encrypted form, so that Claude can resume from it in a later turn of the conversation. That encrypted copy is the `signature`, for example `"signature": "EosnCkYICxIMMb3LzNrMu..."`. It sits, with any summary, inside the `thinking` blocks that precede the answer.